A law student preparing a seminar paper on technology in legal practice needs to describe how an AI developer explains the pressure on lawyers to adopt its tools. She wants the argument stated accurately and credited to whoever made it.

Anthropic set out its view in "Deploying Claude across the legal industry," an article dated May 15, 2026. It argued that legal work was getting more demanding for two reasons: matters were more complex, and clients expected faster turnaround times. From there it made a claim about competition, writing that "The firms and legal departments pulling ahead are the ones embedding agentic AI into how their lawyers actually practice." In her paper, the student should present this as Anthropic's argument as of May 2026, covering both outside law firms and in-house legal departments.